**Q: Where did the record button go? I want to show Claude a browser task by doing it once, but my Claude in Chrome side panel has no such option.**

Your side panel most likely runs as a Claude Cowork session. Recording a workflow in the Claude in Chrome extension exists only in the classic side panel, the older experience that some Enterprise organizations still have. Once a side panel runs as a Cowork session, there is no way to switch it back to the classic version.

On a Pro, Max, Ultra, or Team plan, the alternative is to record a skill in Claude for Mac.